**Pipeline status in riv2025-long-horizon-coding-agent-demo, 2026-02-26**

The CLAUDE.md of Anthropic's riv2025-long-horizon-coding-agent-demo repository, now archived, recorded a "Current State" dated 2026-02-26 that called the end-to-end pipeline fully operational. A GitHub issue with a rocket reaction triggered the agent, passing from issue-poller to the agent-builder workflow. The AWS Bedrock AgentCore container then started, cloned the repository and ran the Claude SDK against Bedrock. Code that the agent generated was committed to the `agent-runtime` branch, and a post-commit hook pushed it.